**I got an email saying my admin claimed my personal Claude account. What is this, and how long do I have?**

This is domain claiming, available on Claude Enterprise plans only. It lets admins claim all existing personal accounts on the organization's verified domain. You receive an email and an in-product notification with a deadline at least 30 days out. By then, you choose between bringing what you can into the Enterprise workspace or starting fresh.

If the organization has turned on HIPAA readiness or customer-managed encryption keys (CMEK), the notification and deadline still arrive, but bringing data isn't offered. Export what you want to keep before the deadline, then start fresh. The export doesn't include your original uploaded files.